# Worked Example: A Dynamic Workflow Run Reaches a $5 Cap

This example follows a Claude Managed Agents (beta) multiagent session with two working threads and one open dynamic workflow run. Its budget amount is `"500"`, which is $5 because the amount is in cents.

**Step 1: the cap is reached.** The platform compares consumed list cost with the cap before each model request. Once consumption reaches $5, each thread is paused at its next check instead of making the request. The session is idled, not terminated.

**Step 2: the stream reports the pause.** The client first receives `session.thread_status_idle` with `stop_reason: budget_reached` as each of the two threads stops. A `session.usage` snapshot follows, and `session.status_idle` with `stop_reason: budget_reached` comes last. Separately, the workflow run that the budget paused gets `workflow_run.status_idle`.

**Step 3: an operator presses stop.** The client sends `user.interrupt`. The run does not end, since the budget had paused it already.

**Step 4: the operator funds more work.** Suppose the snapshot shows a list cost of $5.04. Any new budget above $5.04 satisfies the rule, and $8 is one valid choice. A value of $5.02 does not, although it exceeds the old cap, because it sits below what was consumed. The test is consumed cost alone, and the new value is allowed to be higher or lower than the old cap. The operator could also drop the cap entirely with `"budget": null`.

**Step 5: work resumes.** After the update is accepted, the paused work continues automatically, and the run gets `workflow_run.status_running`.